REVIEW.md in anthropics/anthropic-sdk-python flags as Important a new runtime check of an API response, including a model's tool input, or a new runtime type check of input the caller's types cover, where the code could go on without it. A clearer error for a value that would fail anyway is no justification, nor is being more idiomatic or robust. Exempt are null checks on optional values, values deciding a security or permission question, a tool runner parsing tool input into the tool's declared type, and reading into an error body that may not be an object where the read would otherwise throw. Fields read that way still pass through as-is.